At the two highest effort levels, `xhigh` and `max`, Claude Opus 5 cannot be run with thinking switched off, and the Claude API returns a 400 to a request that tries. Dropping the `thinking` field clears that error but leaves the model on its default, which is adaptive thinking. A developer who really wants no thinking from Claude Opus 5 has to keep `effort` at `high` or below and send `thinking: {type: "disabled"}` explicitly.